**Is a bare agent toolset entry valid?**

*I was sure `default_config` was required, but this passed code review: `{"type": "agent_toolset_20260401"}`. Bug?*

It's valid. On an `agent_toolset_20260401` entry in Claude Managed Agents (beta), `default_config` is optional. Leaving it out enables the agent toolset with the default permission policy, `always_allow`, so its tool calls run without a check.

Amazon Bedrock is the exception: a toolset sent there with no policy gets `auto` (the server determines whether to allow, deny or ask), or `always_ask` (each call waits for approval) where `auto` isn't available. To choose the policy yourself, state it in the entry:

```python
{
    "type": "agent_toolset_20260401",
    "default_config": {
        "permission_policy": {"type": "always_ask"},
    },
}
```